**Seeing a subagent's confirmation request from the main line of work**

In a multiagent session of Claude Managed Agents (beta), a subagent may make a tool call that needs your confirmation or your custom tool's result. A client that follows the primary thread still learns of it, because the server places the subagent's blocking events on the primary thread as well. This server behavior is called cross-posting, and it applies to the events that block a subagent.